Misalignment, verbosity, non-functional code and architectural decay are four ways that work with AI agents can go wrong, according to the listing of one plugin in the Claude marketplace. The listing calls them "core failure modes" and states that the plugin's skills address all four. The plugin in question is Matt Pocock's Skills, a collection of composable agent skills for software engineering.